**Who sustains AI capability after the pilots**

Sustaining and expanding AI capability calls for a dedicated, specialized team, according to Anthropic. That team tests new use cases systematically, offers troubleshooting and technical support, and works out best practices that apply across functions. Anthropic calls such teams centers of excellence and recommends creating them in Step 3, "Scale impact," of its Enterprise AI Transformation Guide for Life Sciences.